**Q: We're about to pick an approach for a Zoom bot and I keep going back and forth between the Meeting SDK and RTMS. How do I decide?**

The Zoom plugin's Meeting SDK Bot (Linux) guide, in anthropics/knowledge-work-plugins, gives four conditions for each choice.

It recommends a Meeting SDK bot, which joins as a real participant, when you need to interact with the meeting through chat or reactions, need local recording control, want to be visible in the participant list, or are processing your own meetings.

It recommends an RTMS bot, an invisible read-only service, when you only need to observe or transcribe, want minimal resource usage, prefer invisible operation, or are processing external meetings.

A bot that must answer in chat therefore points to the Meeting SDK, and one that only produces transcripts points to RTMS.